A short Claude API session gains nothing from being summarized partway, while a long one can gain a good deal. Anthropic measured both for its platform docs: no savings on the short run, and about a third off the bill on the long run, numbers that show direction and are not promised for other workloads. The feature tested was compaction, the server-side summarize-and-continue edit, which pays only in sessions long enough to need it.